When a data shape is already in the repository, an html-plan page cites it instead of retyping it, using `src="path"` together with `lines="a-b"` so the file supplies the text. When the shape is changing, the `diff` attribute shows how: lines begin with `+` or `-`, and all remaining lines begin with a space. Readers respond by commenting on a line or by pressing **Edit**, which returns their change in diff form. All of this is provided by `doc-schema`, a block of html-plan in Anthropic's claude-plugins-community repository.

```
-  state    text NOT NULL,
+  status   text NOT NULL CHECK (status IN ('scheduled','sent','failed')),
   send_at  timestamptz NOT NULL
```